Producing a ramp-up guide for a teammate is something Claude Code can do from a user's local usage of the tool. Someone who has been working in Claude Code and wants to bring a colleague along can have the guide generated from that usage. The capability arrived in version 2.1.101 as the `/team-onboarding` command.